One column named "kind" is all that a school-timetabling assistant has in its log of tool replies, and the developer keeps finding replies that fit two labels. The assistant runs on Claude Haiku 5.5, and its solver takes minutes.

Async tools on the Claude Messages API sort results along two separate lines, so the log needs two columns.

The first is timing. The first result sits in the `user` message right after the call, and a late result is any later one for the same call.

The second is effect. A running result is a `tool_result` block with `status: "running"`, which leaves the call open. A final result is any other `tool_result` block, which ends it.

The solver's opening reply is first and running, which makes the call async. A midway report is late and running, called a progress update. The finished timetable is late and final.